Client-side middleware registration is one of the topics in the Anthropic SDK refusal-fallback examples, and fallback state is another. The examples are runnable programs under `examples/` in the SDK repositories on GitHub, and they show how the application's own SDK client registers middleware for refusal fallback and how it works with fallback state. They exist for Python, TypeScript, Java, Go, Ruby, C# and PHP, but not for Rust.